A researcher, Hana, starts a long Claude Code job before leaving the office. Twice she has returned to find it stopped after a run of `529` errors, hours short of done. Her workaround is a shell loop that relaunches the whole job whenever it exits.

For unattended sessions like hers, Claude Code v2.1.186 or later offers `CLAUDE_CODE_RETRY_WATCHDOG`. Set to `1`, it makes Claude Code keep retrying `429` and `529` capacity errors past the limit in `CLAUDE_CODE_MAX_RETRIES`.

```bash
export CLAUDE_CODE_RETRY_WATCHDOG=1
claude -p "Annotate every notebook in this repository"
```

The variable does not guarantee that the job finishes. Spend limits and exhausted usage credits can still end the retries, so Hana should check both before she leaves a session running overnight.